**Q: My company has Claude Team. Since incognito chats never land in my history, I figured they're invisible to the people running our account. Is that true?**

That belief is mistaken. On Claude Team and Enterprise plans, incognito chats are included in the organizational data exports that are available to account Owners. An incognito chat is a temporary conversation that isn't saved to your chat history or to Claude's memory, but staying out of your own history doesn't remove it from those exports. On these plans incognito chats are also retained for 30 days for safety, or longer in accordance with your organization's data retention policy.